**So here's our setup: one long-lived `ant` worker handles every session in our self-hosted Claude Managed Agents environment, all in the same box. We'd prefer to start from a clean container each time. Is there a hook for that?**

Yes, the `--on-work <script>` flag. Given that flag, `ant beta:worker poll` invokes your script for each work item, and the script can spin up a fresh container for the session.

On the host:

```sh
ant beta:worker poll --environment-id env_... --on-work <script>
```

As the container's entrypoint:

```sh
ant beta:worker run --workdir <dir>
```

One exception applies. The CLI worker does not mount memory stores, so a session that needs them should have the SDK worker, `EnvironmentWorker.handle_item()`, running in the container in place of `ant beta:worker run`.